# Case study: Claude Code dictation that fails on a network with a proxy

Three colleagues on a proxied network found that voice dictation in Claude Code, which streams audio to Anthropic's transcription service, produced no text. Each saw something different.

**First report: `Dictation error: Couldn’t connect to the speech service`.** Behind a proxy, this message and its sibling `Dictation error: WebSocket error:` call for a search for a certificate error such as `unable to get local issuer certificate`. Such an error places the problem in the case of dictation failing behind a TLS-inspecting proxy.

**Second report: `Voice stream error: WebSocket upgrade rejected with HTTP <status>`, with a status in the 400 range.** The network was not down, since a server had refused the connection and returned a status. For the 400 range, the usual explanations are a stale sign-in, or a proxy or bot-protection service replying where the transcription service should have. The order of work is `/login` first, then a check for a VPN or proxy on the network path if the status persists. Claude Code does not retry a 400-range status. For a status outside that range, it retries once before showing the message, provided recording is still under way when the rejection comes in.

**Third report: `Voice connection failed`, only after speaking.** This colleague ran a native build of v2.1.230. In v2.1.229 through v2.1.231, native builds didn't display the WebSocket rejection message. Recording continued, the footer in hold mode (recording while the key is held) kept showing `listening…`, and `Voice connection failed` appeared after recording stopped. On those builds, the third symptom could have the same cause as the second, so the same sign-in and proxy checks applied.